The condense_part prompt in Anthropic's Clinical Trial Forecast skill keeps the simulation model's private vocabulary out of a condensed report part. Three kinds of term are barred: parameter ids, symbols (the prompt lists θ, K, W and R), and labels that the model gave to a component or a scenario. In their place, Claude is told to say what the thing is and, in the case of a scenario, what it assumes.